**Custom URI scheme entries**

A custom URI scheme entry in the **Allowed link URIs** field of a Claude Connectors Directory listing can be written with or without the trailing colon, as `example-app` or `example-app:`. Either form matches any URL whose scheme is `example-app:`. Such URLs are typically deep links from an MCP App into the developer's native mobile or desktop app. Claude Desktop doesn't open these links.